"If we cared a bit less about weight and more about cost, would we still pick this one?" A program director asks this at every design review, and her team usually has no answer prepared.

With the Claude for Manufacturing plugin, the answer comes with the comparison. Its `trade-study-report` skill, which ranks design options from a scoring matrix, runs a sensitivity analysis every time, not only when someone asks. The analysis shows where the winner flips, which criterion the decision actually rests on, and whether some option never wins under any plausible weighting.

The skill also writes a memo. It names what was ruled out and why, and it lists the risks still open even in the option it recommends. Her team can start it by asking "how sensitive is this decision to the weighting?"